**Q: I run the numbers for our site every week and I'm tired of clicking around dashboards. What kinds of reports could I actually get out of the Google Analytics by Markifact plugin for Claude?**

The plugin's listing in the Claude marketplace names four kinds. It says that Markifact's Google Analytics MCP, which the Google Analytics by Markifact plugin uses, pulls traffic reports, conversion reports, funnel reports and real-time reports from Google Analytics 4, usually shortened to GA4. The listing adds one capability beyond reporting: the same MCP audits tracking. So on the reading side, Markifact describes a tool that retrieves those four GA4 report types and also audits your tracking.